`disable_telemetry = true` and the `DO_NOT_TRACK` environment variable were the two ways to stop the Claude Science desktop app (since closed) from sending product-usage telemetry and error reports on managed devices; either one was enough. The config.toml key, deployable through MDM, went at the top of the file above the first line in square brackets:

```toml
disable_telemetry = true
```

`DO_NOT_TRACK` was set, for example to 1, where the app read it at launch. Both were device-level settings, and Organization settings had no per-member or per-organization telemetry toggle.